Before the spring season, the owner of a small garden-supply shop wants to group customers who share an interest, write a phone notification and an email for them, and set up a sequence of follow-up steps. He already uses Pushwoosh and would rather type requests than click through forms.

The Pushwoosh ManyMoney plugin, listed in the Claude marketplace, covers each of those tasks from his AI client. It lets users create audience segments and events. It lets them draft presets for four channels: push, email, SMS and in-app. It also lets them build Customer Journeys and adjust existing ones. He connects the plugin to his Pushwoosh project and asks in natural language, first for the segment, then for the push and email presets, then for the journey.